A real-estate listing assistant rewrites its instructions midway through each chat. Since moving to Claude Fable 5.2, those chats die with a 400 error reading `The block is bound to a different conversation`. The developer needs them running again tonight.

The error comes from the prefix check, which fails when content before a thinking block has changed. A beta option for Claude Fable 5.2 and Claude Mythos 5.2 tells the Claude API to drop the affected blocks and carry on. He sends the beta header `thinking-binding-controls-2026-08-01` and sets `thinking.block_binding.prefix_mismatch_behavior` to `"drop_block"`. The nested setting inside `thinking` looks like this:

```json
"block_binding": {
  "prefix_mismatch_behavior": "drop_block"
}
```

Each dropped block is then listed in `input_transformations`, an array at the top level of the response. Logging that array shows him which blocks were lost. The setting is a stopgap until the edit itself is fixed.